**I'm writing a project scaffolding command for Claude Code, and my plan was to have people pass the architecture, the tech stack and the deployment approach as positional arguments. That's the cleanest way, right?**

Not according to the command-development skill in the plugin-dev plugin of anthropics/claude-plugins-official. It names those very three things as choices to put to the user through AskUserQuestion, the tool for asking multiple-choice questions with described options. Its example keeps only the project name as an argument:

```markdown
Project name from argument: $1

Now use AskUserQuestion to choose:
- Architecture pattern
- Technology stack
- Deployment strategy

These require explanation, so questions work better than arguments.
```

The reason is stated in that last line: architecture pattern, technology stack and deployment strategy all require explanation, which a question can supply through its option descriptions.